On her third run of a fraud-review demo, a data analyst sees far more verdicts than the five cases she submitted. She considers wiping the collections before every run.

Nothing is broken. In the Claude Cookbook's MongoDB Atlas fraud-review example for Claude Managed Agents, the `transaction_decisions` and `audit_events` collections are append-only, so earlier runs stay in them. One run's results are read back by capturing a `run_start` timestamp before the run and filtering on it. The field names differ: decisions use `created_at`, and audit events use `timestamp`. In Python, with `db` as the `pymongo` database:

```python
from datetime import UTC, datetime

run_start = datetime.now(UTC)
# ... stream the session and service its tool calls ...

decisions = list(db["transaction_decisions"].find(
    {"created_at": {"$gte": run_start}}, {"_id": 0}))
audits = list(db["audit_events"].find(
    {"timestamp": {"$gte": run_start}}, {"_id": 0}))
```